**Approve Spend Limit Increase Request**

Approve Spend Limit Increase Request is a beta organization endpoint in the Claude API that approves a pending spend limit increase request. It uses `POST`, with the request's ID in the path followed by `/approve`. Its counterpart for turning a pending request down is the Deny Spend Limit Increase Request endpoint, whose path ends in `/deny` instead.

```
POST /v1/organizations/spend_limit_increase_requests/{spend_limit_increase_request_id}/approve
```